Vets at a chain of animal clinics want to look up appointment histories from Claude Enterprise. The clinic's MCP server is already reachable over an MCP tunnel, but sign-in stalls because the identity provider lives on the private network. The developer picks **Tunnel OAuth configuration**, a connector setting that holds the OAuth URLs so the metadata documents stay as they are.

The first job is giving the authorization server its own tunnel route. After that, the developer gathers five values for an Owner to enter: Issuer, Authorization endpoint, Token endpoint, Registration endpoint (which is optional), and Requested scopes. Each endpoint's path comes from the authorization server's metadata and is copied exactly as written. A token path of `/oauth/token`, for instance, stays `/oauth/token`, so on a route named `auth` it becomes `https://auth.abc123.tunnel.anthropic.com/oauth/token`.